Letting the tunnel stack generate its own certificates is possible in Claude Enterprise MCP tunnels, at the price of having the certificate authority (CA) key in the deployment. The setup component produces a CA and a server certificate for `mcp-proxy`, and adds the CA by way of the beta tunnel certificate API. Take this route only after ruling out your own server certificate and your own CA. It is the setup token option, so the engineer tells the Owner that a setup token is required.